**Looking for an older comment in the report or the API**

Downloading the report or querying the Compliance API will not reveal an attestation comment that has disappeared from view on the Security posture page in claude.ai, and no member of the organization can read it on the page either. The comment has not been deleted; it remains stored with the attestation. This is a hidden comment, one saved before data-handling settings that stop the organization from saving comments came to apply.